Someone working through Anthropic's tutorial on Retrieval Augmented Generation (RAG) with Claude has three things available: a notebook to follow, files to run examples and tests on, and scripts for evaluation. The main tutorial notebook is named `guide.ipynb`, the data files for examples and testing are under `data/`, and the evaluation scripts are under `evaluation/`. All three belong to one folder of the anthropics/claude-cookbooks repository on GitHub:

```
capabilities/retrieval_augmented_generation/
```